**Q: Everyone on my team already agrees we need tools like Claude Code. What would collecting telemetry actually tell us?**

Kashyap Coimbatore Murali's Claude Code ROI guide, in the anthropics/claude-code-monitoring-guide repository, starts from that same assumption: the team probably understands the need for developer productivity tools already. What is missing, the author argues, is telemetry (usage and cost metrics exported from Claude Code) to answer three questions. First, are developers actually using Claude Code? Second, which teams are getting the most value from it? Third, what is the real cost per feature or per bug fix? The guide then sets up OpenTelemetry metrics and Prometheus so that leadership has data on adoption, value by team and cost.